An administrator at a design agency set a list of permitted Claude services only in the settings that claude.ai distributes to his organization. He reports the rule as enforced everywhere, and a colleague asks whether it really covers every laptop.

It doesn't. The list is Claude Code's `allowedProviders` setting (v2.1.285 or later), which names the services a managed machine may reach Claude through. When it exists only in server-managed settings, it reaches just the sessions that fetch the organization's settings. A session that doesn't fetch them never receives the list.

For managed machines, he should put `allowedProviders` in the managed source that already carries the rest of his policy. The server-managed copy still has a use as a convenience for machines that device management can't reach, but he shouldn't count it as enforcement.